**Do I really have to hand-write the code that executes custom tools and posts results back to a Claude Managed Agents session? It's a lot of boilerplate.**

The TypeScript SDK has a session tool runner for that work. It runs the custom tool calls that are allowed, sends their results to the session, and reconnects for you. Create it from the `beta` sessions API with the session ID and your tools:

```typescript
// runTests is a tool defined with betaZodTool
const runner = client.beta.sessions.events.toolRunner(session.id, {
  tools: [runTests],
  maxIdleMs: 0,
});
```

Setting `maxIdleMs: 0` means there is no idle timeout. You still need your own event loop next to the runner, since it neither sends confirmations nor shows you the agent's messages. Use the latest SDK version, because an older runner can run a denied call.